`limit` and `page` are the pagination query parameters of List Plugin Shares (`GET /v1/organizations/plugins/{plugin_id}/shares`) in the Claude API's Plugins API for Claude Enterprise organizations. `limit` sets the number of items per page, defaults to 20, and ranges from 1 to 100. `page`, a string with a maximum length of 2048, takes the `next_page` token from the previous response. Each response contains a `data` array of shares and a `next_page` value that is a string or null.